**Q: Our provider serves a model that natively has a 1M context window, but caps it at 200K. Can I get Claude Desktop to summarize sooner?**

Yes, set the auto-compact window, the size at which a session compacts. An administrator uses it to make Claude Desktop sessions on an LLM gateway compact earlier, meaning that they summarize the conversation and continue from the summary at a smaller size.

Your case is a mismatch between the assumed and the real window. From Claude Desktop 2.19675.0, a session on the standard picker entry assumes 1M tokens for a model it recognizes as natively 1M, and it can't read the provider's 200K cap through the gateway. Requests past that cap fail, and the session compacts and retries only if the provider's too-long error arrives unchanged.